A pottery studio runs a chat helper over its long kiln-firing manual, and every answer shows the sentence it came from. Members ask similar questions all week, so the developer wonders whether the passage references in earlier answers can be stored on the API side and reused.

In the Claude API, those references come from the citations feature, and reuse of request content comes from prompt caching. The two work together, but only on the input side. Citation blocks that Claude generates in a response cannot be cached directly. The document they point to can be cached, so the manual is the thing to mark. For best performance, add `cache_control` to the top-level `document` content block that holds it, for example `"cache_control": {"type": "ephemeral"}` beside `"citations": {"enabled": True}` in a Python Messages API request to `claude-opus-5-6`. Later requests that send the same manual benefit from the cached content.